**Two headers for one parameter**

If encoded and plain tool parameter values traveled under different HTTP header names, nobody could mistake a literal value for an encoded one. The price is that a gateway would have to look in two places for each parameter, the set of header names would be twice as large, and the protocol would need a rule for requests that carry both. For those reasons SEP-2243 (Model Context Protocol proposal for the Streamable HTTP transport, created 2026-02-04) kept everything in `Mcp-Param-{Name}` with a `=?base64?{value}?=` wrapper. The design it turned down was the separate header name, illustrated as `Mcp-ParamEncoded-{Name}`.